A chart-code generator on the Claude API suddenly fails a test that it passed for months. The developer reads the output and finds it correct. The plotting library released a new version with a different default, and the stored answer still reflects the old one.

Expected answers in eval cases can go stale, and a library changing its default in a new version is one way it happens. When reporting this in an audit of a Claude API eval, the useful form names both the case and the cause: "Case 14's expected answer looks stale - the library changed its default in v3". The eval's author can act on that sentence, whereas "some labels may be stale" points nowhere. The developer adds why it might matter, proposes updating the expected answer, and lets the author decide.